**I've heard BlackLine runs on Claude alongside something called Verity AI. Have I got that right?**

Yes. BlackLine's Claude Marketplace listing names both, describing the platform as "Powered by Verity AI and Claude." The listing goes on to say that BlackLine pairs advanced AI capabilities with deep expertise in financial processes and with built-in controls. By the listing's account, the purpose of that combination is greater efficiency, accuracy and confidence across financial operations. Those benefits are claims made in the listing, which presents the AI, the process expertise and the controls as working together.